**When a Claude Enterprise seat fee includes usage**

Whether usage comes with the seat depends on the Claude Enterprise plan. Under current usage-based billing it does not, since usage is a charge of its own on top of the seat fee. A flat per-seat monthly fee with a usage allowance built in identifies the other model, which new contracts cannot get: the legacy seat-based plan with Standard and Premium seats.